**Comparison: sources of usage data in Claude Enterprise once CMEK is on**

An administrator who wants to see how Claude is used has several sources. A customer-managed encryption key (CMEK) on Claude Enterprise affects each one differently.

| Source | Status under CMEK |
| --- | --- |
| Compliance API local session transcripts (sessions on users' machines) | Encrypted with your key. If the key can't be used, the messages endpoint returns 503 Service Unavailable, while session metadata is still listed. |
| Skill and connector analytics, in the claude.ai dashboard or the Claude Enterprise Analytics API | Changed. Chat usage is excluded, custom connector names are hidden, and custom skill and custom plugin names become a placeholder. |
| OpenTelemetry export from Cowork sessions in the cloud | Off. |
| Claude smart reports | Off regardless of organization settings. |
| Claude Code contribution metrics from GitHub (beta) | Off regardless of organization settings. |
| Thumbs-up and thumbs-down ratings | Off, so members can't rate responses. |

Two rows extend to the unified Claude experience, which combines chat and Cowork. Its chats are among those left out of skill and connector analytics. Its cloud runs of scheduled tasks, and the cloud-run part of a chat, produce no OpenTelemetry export. The content itself is encrypted with your key: chats on the web, in Claude Desktop, and in the mobile apps, and each scheduled task's name, instructions, and run content.

Claude in Slack declines requests under CMEK, even when an admin has enabled it.

Claude Code's operational telemetry is a separate matter. When Claude Code connects through an LLM gateway or proxy (a custom `ANTHROPIC_BASE_URL`), CMEK doesn't apply to that telemetry. Setting the `DISABLE_TELEMETRY` environment variable to `1` turns it off.